An agent reads an attached CSV, works in an attached repository and relies on memory that persists across sessions, all in Anthropic's cloud. Before its tools move to a container you run, each of those three attachments needs another look. Claude Managed Agents (beta) mounts `file` and `github_repository` resources differently there, and memory stores differ as well. The differences apply to the self-hosted sandbox, the environment type chosen with `config: {type: "self_hosted"}`.